Linked billing (beta) in Kilo by Anaconda offers two ways to pay Anthropic for Claude usage in the coding agent: drawing on an existing Anthropic commitment, or paying as you go. Two limits apply. Some credits can't be used, and any subscription that Kilo by Anaconda itself charges is billed separately from the Claude usage.